Owen works for a parent company but is logged in to Claude Code with the claude.ai account of a recently acquired subsidiary. Since IT updated his laptop, Claude Code exits as soon as it starts, and logging in to the subsidiary again produces an error.

IT deployed `forceLoginOrgUUID` with only the parent company's organization. With that key set, Claude Code reports an error for a claude.ai login to any unlisted organization, and it exits at startup if the claude.ai credential in use belongs to one. A login that was already on the machine gets no exemption.

To keep Owen's login allowed, the administrator adds the subsidiary's organization ID to a `forceLoginOrgUUID` array in managed settings:

```json
{
  "forceLoginMethod": "claudeai",
  "forceLoginOrgUUID": [
    "xxxxxxxx-xxxx-xxxx-xxxx-xxxxxxxxxxxx",
    "yyyyyyyy-yyyy-yyyy-yyyy-yyyyyyyyyyyy"
  ]
}
```